A retired loan officer has been brought in for an afternoon to check the lending rules extracted from a bank's old system. The developer sitting beside him wants to go through them one at a time instead of scrolling a long document.

The code-modernization plugin's live pane for Claude Code (early access, enabled with `CLAUDE_CODE_ENABLE_FUNCTION_HOOKS=1`) has a review deck for business rules. It opens with:

```
/modernize-review-pane [flagged|p0|all] [filter]
```

The deck pages through rule cards in the band above the prompt. Each card shows the rule, its citation, its Given / When / Then form, the suspected defect, and the question for an SME (subject-matter expert). Once a rule has a verdict, the card also shows that verdict and the reviewer's note. The default, `flagged`, selects the P0 rules with a defect, an SME note or less than High confidence. The filter matches an id, a domain, a title or a cited file.